**Q: I run IT for a company that already uses Azure. Can we give staff Claude Desktop but have it use the Claude models on Microsoft Foundry? What's the overall process?**

Yes. The deployment is called Claude Desktop on 3P (third-party) with Microsoft Foundry, and it is set up by IT administrators. The work has three parts:

1. Set up Microsoft Foundry: create a Foundry resource in your Azure subscription and deploy the Claude models you intend to serve.
2. Choose an authentication approach for your organization: a shared API key, in-app Entra ID sign-in, or a credential helper, which is an executable that supplies the credential at runtime.
3. Configure the Claude Desktop app, through its managed configuration, to use the Claude models on Microsoft Foundry.